Before adding Claude to a ski resort's snow-report service, the Go team holds a short design meeting. They need machine-readable reports from patrollers' radio notes, and they disagree on whether to describe the shape in Go code or in plain JSON.

Structured outputs on the Claude API support both, and in the Go SDK the choice also decides which method is called.

**Struct as the schema.** This route is in beta and goes through `client.Beta.Messages.New`. The SDK generates and transforms the JSON schema from the struct and unmarshals the response into it:

```go
OutputConfig: anthropic.BetaOutputConfigParam{
	Format: anthropic.BetaJSONOutputFormatParam{Schema: &report},
},
```

**Raw JSON schema.** This route works with the stable `client.Messages.New`. The team writes the schema itself, and at the API level it travels in `output_config.format` with `type: "json_schema"`.

A team that accepts a beta feature can take the struct; one that wants the stable method writes the schema.